On Claude Models on Google Cloud (Anthropic managed), the environment worker for a Claude Managed Agents self-hosted sandbox (beta) is code that you author. An environment worker is the process on your infrastructure that claims queued sessions, runs each tool call locally, and posts the result back. On this platform it calls the Environments Work endpoints directly and authenticates with Google Cloud credentials, instead of being one of the prebuilt workers.